When the audio state of a screen share changes in the Zoom Video SDK for Web, the app can receive a payload whose `state` is either `'on'` or `'off'` by listening for `share-audio-change`. A change to the share privilege is reported separately, as a `SharePrivilege` value in a field called `privilege`, and the event that delivers it is `share-privilege-change`. The Zoom plugin in the anthropics/knowledge-work-plugins repository documents both.

```javascript
client.on('share-audio-change', (payload) => {
  console.log(payload.state); // 'on' or 'off'
});

client.on('share-privilege-change', (payload) => {
  console.log(payload.privilege);
});
```